When a new rule comes out, a compliance manager at a hardware distributor spends the afternoon opening internal documents one by one, trying to work out which are affected and whom to email.

The regulatory-legal plugin from Anthropic's claude-for-legal repository prepares for that moment during setup. Part 3 of `/regulatory-legal:cold-start-interview`, allotted 2-3 minutes, indexes the policy library, meaning the company's collection of internal policies. Every incoming regulatory change is then diffed (compared) against this library to find which policies it touches and who owns them. Two skills draw on the index: `/regulatory-legal:policy-diff`, which shows which internal policies a new rule affects and what needs updating, and `/regulatory-legal:gaps`, which tracks what is flagged and not yet closed. The plugin's outputs are drafts for attorney review, not legal conclusions.